**`foreign_prefix` in preserved thinking**

`foreign_prefix`, with kind `unrelated`, is the Claude API's diagnosis for a `thinking` block replayed from another conversation. A block's `signature` records the conversation that produced it, so it cannot verify elsewhere. This pattern appears on a long conversation. A short one reports an ordinary `system_and_tools_changed` pattern with kind `multiple` for the same mistake. The fix is to correct the session keying, and session keys and multiplexed stores are the places to inspect.